**Telling a configured value from a placeholder in the Zoom scribe skill**

When checking whether the environment for the Zoom plugin's scribe skill is configured, a variable that contains only a shell placeholder does not count as set up. The skill's reference file, `skills/scribe/references/environment-variables.md` in the partner-built Zoom plugin (anthropics/knowledge-work-plugins on GitHub), says that such placeholders are not valid configured values. If the issuer key for JWT authentication reads as the literal text below, it is a placeholder and not a credential:

```
${ZOOM_API_KEY}
```